**What arguments does the data-loading helper in the Claude Cookbook MongoDB RAG tutorial expect? I want to call it with my own list of files.**

The Python helper in "How to build a RAG system using Claude and MongoDB" (Claude Cookbook, March 6, 2024) takes two parameters:

```python
def download_and_combine_parquet_files(parquet_file_urls, hf_token):
```

`parquet_file_urls` is a list of strings. Each is a URL pointing to a Parquet file that holds a sub-collection of the tech-news-embeddings dataset. `hf_token` is a string containing a Hugging Face authorization token, which you can create or copy from the Hugging Face platform. The notebook calls it like this, where `parquet_files` is its URL list:

```python
combined_df = download_and_combine_parquet_files(parquet_files, hf_token)
```